**Our gateway can't take 64 MiB bodies. Can we still turn on Send file content for Inference hooks?**

Yes, if an Owner lowers **Largest file size (MB)** so that file frames stay under what your server accepts. The rule is either-or: before an Owner turns on **Send file content**, your AI security server accepts request bodies up to 64 MiB, or the file size setting comes down to fit.

No Inference hooks frame of any kind exceeds 64 MiB, and requests aren't compressed, so the size on the wire is the full size. One caveat matters for your gateway: lowering **Largest file size (MB)** doesn't shrink prompt frames, the requests that carry conversation transcripts. Inference hooks are limited to Claude Enterprise organizations, and file checks, the feature that sends file frames, are in beta.